**`"drop_block"` is a temporary setting**

`"drop_block"` is the non-default value of `prefix_mismatch_behavior` on Claude Fable 5.2. It applies when code has edited `system`, `tools` or earlier messages and then resends thinking blocks: the API discards the affected blocks and continues without that reasoning. It requires the `thinking-binding-controls-2026-08-01` beta header.

```text
thinking.block_binding.prefix_mismatch_behavior: "drop_block"
```

Use it only as a stopgap while the edits are being fixed, since dropping blocks can raise output tokens. The default, `"error"`, is the other production choice and returns a 400 error.